Under the heading "the rules written beforehand", the report of a measured latency search on a Claude API workload sets out more than rules. A measured search weighs many changes on an eval, and its five decision rules are written down early, once the baseline (the current setup) has been run. Alongside those rules, this part of the report gives two further items: the budget for measuring that the user approved, and how much was actually spent.